**Q: Someone on my team claims the "keep tool outputs small" instruction for Claude Opus 5.6 is free savings with zero downside. True?**

Only the savings part holds up. The instruction in question goes at the start of the system prompt and tells Claude Opus 5.6 to keep each tool output small, use narrow search terms, and widen only if the first look misses. In Anthropic's testing it reduced needless research and cut cost by 10–33 percent on document and research tasks. The same testing showed slightly lower scores on web research and workflow evaluations.

Run your own tasks with and without the instruction and compare quality before you ship it. It's intended for non-coding work where you actually observe over-reading, and it isn't recommended for coding.